**`tool_runner`, `toolRunner`, `ToolRunner`, `NewToolRunner`: one feature, six SDKs**

These method names all start the tool runner, the Claude SDK abstraction that runs the tool-use loop. Each one sits under the client's beta messages namespace, and the spelling depends on the language. Python uses snake case, three languages share `toolRunner`, C# capitalizes it, and Go adds a `New` prefix.

- Python: `client.beta.messages.tool_runner()`
- TypeScript: `client.beta.messages.toolRunner()`
- Java: `client.beta().messages().toolRunner()`
- PHP: `$client->beta->messages->toolRunner()`
- C#: `client.Beta.Messages.ToolRunner()`
- Go: `client.Beta.Messages.NewToolRunner()`